To show a client how their money is spread, a report pairs a pie or bar chart of current allocation with a four-column table: asset class, % of portfolio, $ value and benchmark %. For position-level detail, a seven-column table gives security, asset class, shares, price, value, % of portfolio and quarter-to-date (QTD) return. These are the allocation overview and holdings detail steps of client-report, a skill in Anthropic's anthropics/financial-services repository.